"Eligible, with an exception" is the accurate way to describe zero data retention for Messages API requests that set how many tokens Claude spends. The exception concerns Covered Models, to which restrictions apply. HIPAA is the second data handling category, and there the status is eligible. The feature with these two statuses is the effort parameter, set through `output_config.effort` and sent to `/v1/messages`.